Everything looks healthy to the guides at a kayak tour operator: their Claude Enterprise scheduling assistant still answers. The developer knows better, because the credential change on the MCP tunnel's Docker Compose host just failed halfway, and a host reboot is planned tonight.

Replacing a connect token on Docker Compose starts by overwriting `data/connect-token`, then briefly running a second tunnel client that reads the new value. When that second client fails, the old tunnel client keeps serving, which explains the calm. The risk is a restart. A tunnel client reads its token at startup, so the old client would pick up whatever `data/connect-token` holds at that moment.

After removing the second client, the developer decides whether the cause can be corrected immediately. If it can't, she stores the old token in that file again, using the command from the **Store the new token** step.